**A conversation about an empty thinking panel on Claude Opus 5.6**

Priya's terminal app streamed responses from the Claude API with the Anthropic Python SDK, and she asked her colleague Tom why its thinking area stayed blank.

"My loop prints a header when `event.type` is `"content_block_start"` and `event.content_block.type` is `"thinking"`," she said. "That event marks the start of a thinking block, but I get no thinking text to put under the header."

Tom asked what she was sending for `thinking`. She had `{"type": "adaptive"}` and nothing more.

"Then `display` is at its default," he said. "On Opus 4.7+, Sonnet 5+, Fable 5/5.1/5.2 and Mythos 5/5.1/5.2, that default is omitted, and the thinking text is empty. A summary is opt-in." He rewrote the call:

```python
with client.messages.stream(
    model="claude-opus-5-6",
    max_tokens=64000,
    thinking={"type": "adaptive", "display": "summarized"},
    messages=[{"role": "user", "content": "Analyze this problem"}]
) as stream:
    for event in stream:
        if event.type == "content_block_start":
            if event.content_block.type == "thinking":
                print("\n[Thinking...]")
            elif event.content_block.type == "text":
                print("\n[Response:]")
        elif event.type == "content_block_delta":
            if event.delta.type == "thinking_delta":
                print(event.delta.thinking, end="", flush=True)
            elif event.delta.type == "text_delta":
                print(event.delta.text, end="", flush=True)
```

He pointed to the second branch. Incremental content comes in `"content_block_delta"` events, and the delta's type says which field to read: `thinking` for a `"thinking_delta"`, `text` for a `"text_delta"`.

Priya asked whether the summary would now scroll by while the model was thinking. Tom said it would not on this model. Claude Opus 5.6 and Claude Sonnet 5.6 deliver a summary only when its thinking block finishes, so her panel should be designed to fill at that moment.